Error-code classes and constants in the Claude API SDKs (latest versions) take their names from the codes they stand for, one per code. The monthly spend cap code, `enforced_spend_limit_reached`, appears in each language as follows:

| SDK | Class or constant |
|---|---|
| Python | `anthropic.EnforcedSpendLimitReachedError` |
| TypeScript | `Anthropic.EnforcedSpendLimitReachedError` |
| Ruby | `Anthropic::EnforcedSpendLimitReachedError` |
| Java | `com.anthropic.models.EnforcedSpendLimitReachedException` |
| PHP | `Anthropic\EnforcedSpendLimitReachedException` |
| C# | `Anthropic.Models.AnthropicEnforcedSpendLimitReachedException` |
| Go | `anthropic.ErrorCodeEnforcedSpendLimitReached` |
| Rust | `ErrorCode::EnforcedSpendLimitReached` |

Classes for other codes might sit in other namespaces.